**If I make a typo in one of our server-managed settings, does Claude Code throw out the whole config? And could the broken entry still run?**

One bad entry doesn't discard the rest. In Claude Code v2.1.169 or later, when part of a server-managed payload (the settings delivered from the claude.ai console to Team and Enterprise clients) fails schema validation, Claude Code shows a validation error and applies all the remaining valid settings. Certain keys fall back to a stricter value when invalid.

The broken entry won't run. The security approval dialog, which asks users in some sessions to approve settings such as shell commands, evaluates the salvaged payload. An invalid entry that was stripped out is therefore never offered for approval and never executes.